In Claude's Messages API, a `search_result` block (your content, labeled with a source and title so it can be cited) can go in either of two positions. It can be returned inside a tool result from one of your custom tools, or placed straight into a user message as top-level content. The block has the same structure in both positions. Assistant messages containing search results are rejected.

```json
{
  "type": "search_result",
  "source": "https://docs.company.com/guide",
  "title": "User Guide",
  "content": [{ "type": "text", "text": "Important documentation..." }],
  "citations": { "enabled": true }
}
```